Neither the step nor the starting amount of a Claude API ramp limit is a constant. A ramp limit caps how fast an organization's token usage on a model grows: the step is the margin allowed above the recent per-minute peak, and the starting amount is the floor the limit never drops below. Both vary by model, and both can change. The 429 error message for a ramp limit usually states the step along with the current ramp limit and the rate limit.